**How to bring in-app Workforce Identity sign-in to Claude Code**

Use these steps when the **Connection** page of the Enterprise Admin Console shows **Vertex AI** with **Workforce Identity**, so that Claude Desktop already signs users in to Google Cloud through your identity provider. Claude Code takes the same fields from that page. It supports this sign-in from version 2.1.345, the version that also adds in-app Entra ID sign-in; in-app Google sign-in came in 2.1.340. On anything earlier than 2.1.345, each developer needs personal Google Cloud credentials. Do the setup before developers update.

1. **Check accounts.** Each developer needs an identity provider account that your workforce pool gives access to the project.
2. **Open the network.** The terminal needs your identity provider and `sts.googleapis.com`. The browser needs your identity provider.
3. **Read Workforce Identity sign-in flow.** If it's `browser` or empty, register the redirect URI for the terminal. If it's `broker`, Claude Code doesn't sign developers in until you allow browser sign-in.
4. **Review Collector authentication.** If it's **Reuse the inference credential**, Claude Code will also send each developer's access token to your OpenTelemetry collector. The same is true of in-app Entra ID sign-in.
5. **Tell developers what changes.** Once Claude Code handles the sign-in, it refuses every prompt until the developer runs `/login`, and their own cloud credentials no longer sign model requests.
6. **Confirm the registration.** After sign-in from Claude Code is turned on, ask one developer on 2.1.345 or later to run `/login` and complete the sign-in at the identity provider. Then have them run `/status`. The **Google Cloud sign-in** row should read `signed in`.